Two teammates at a game studio compare failures in Claude Code. Both messages complain that a string is too long, but one says 128 and the other says 200, and they suspect that one number is a typo. Both numbers are correct. Claude Code has two separate request errors about the length of tool names:

```
tools.N.custom.name: String should have at most 128 characters
tool_use.name: String should have at most 200 characters
```

The field at the start of each message shows which limit was exceeded. A name in `tools.N.custom.name` may have at most 128 characters, and a name in `tool_use.name` may have at most 200 characters. Both errors apply in the Claude Code CLI, the Desktop app and cloud sessions, because all three wrap the same CLI.